A student-housing finder has Claude compare listings across several web pages at once. Its developer wrote one wrapper that attaches a screenshot and a caption to every browser action, including the ones that manage tabs.

The Claude API's browser use toolset distinguishes these cases. A member tool's `tool_result` may contain `text` and `image` blocks, and it may add one `browser_state` block, a type that browser use results are allowed on top of those two. The tab-management members are different: they return the `browser_state` block alone.

The wrapper therefore needs two branches. For a member such as `navigate`, it can send text and images with at most one `browser_state` block. For a tab-management member, it drops the screenshot and caption. Both branches must echo `"toolset_name": "browser"` in the result, or the result is rejected.